**Q: I'm new to this and poking at the assistant-ui quickstart for Claude Managed Agents. I figured any file the agent writes in its sandbox would turn into a download in the chat. Is that how it works?**

No, the location matters. In this quickstart from anthropics/claude-quickstarts, deliverables belong in `/mnt/session/outputs/` if they are to show up as download chips, the download items the chat UI displays.

Files going the other way have their own rule. The composer mounts an upload at `/mnt/session/uploads/<file_id>/<name>`, and the message tells the agent that exact path. The mounted path and the announced path must always be the same string, so if you change how uploads are mounted, change the note in the message to match.